# Glossary of tokens seen in `ant` command lines

These entries explain pieces of syntax from scripts for the Anthropic CLI, `ant`, mostly in its `beta:` commands for Managed Agents.

**`'@completion'`** generates shell completion. It is followed by `zsh`, `bash`, `fish` or `pwsh`, as in `ant '@completion' fish`. The quotes are part of the usage: PowerShell treats the bare word as a variable and drops it.

**`events:`** is the top-level key of the YAML body that `ant beta:sessions:events send` reads from stdin. A user message looks like this, and `> /dev/null` throws away the send command's own output:

```sh
ant beta:sessions:events send --session-id "$SID" > /dev/null <<'YAML'
events:
  - type: user.message
    content:
      - type: text
        text: Describe the test layout
YAML
```

**`--max-items N`** caps how many results a list command returns, which makes a pipe through `head` unnecessary.

**`requires_action`** is a value of `stop_reason.type` on a `session.status_idle` event. It signals that the session needs something from the user, such as approval of a paused call, which can be given through `ant beta:sessions connect`.

**`--transform id -r`** makes a list command emit plain IDs, one per line, suitable as input for `xargs`.

**`--transform '{type,text:content.#(type=="text").text,err:error.message}'`** is a GJSON path that builds a three-field object. Combined with `--format jsonl` on `ant beta:sessions:events stream`, it turns every event into one line of JSON. The names `text` and `err` are labels chosen in the path: `text` holds the text of the content entry whose type is `text`, and `err` holds `error.message`.